Two translators split a client handbook between them, and one of them wants to know how he would bring in his partner, find what she has shared with him and suggest changes to it. They are looking at Docfarm, a plugin in the Claude marketplace for hosting and collaborating on documents. Among its tools, which are the named operations the plugin provides, four concern collaboration: `invite_collaborator`, `list_shared_with_me`, `read_shared_doc` and `propose_edit`. Those names correspond to the steps he has in mind, from inviting a person to proposing an edit. Docfarm's listing says teammates are invited via email and can view, comment or edit from any AI agent they use. The plugin also provides two further tools, `draft_followup` and `whats_possible`.